A subtitle-checking tool for a film festival raises an exception whenever its agent's session reports trouble, which tears down the Ruby listener. The team then has no view of whatever the agent does next.

A `session.error` event in Claude Managed Agents does not call for leaving the stream, because the session's work can stay open. Report the problem and keep iterating. Read the message nil-safely with `&.`, and supply a fallback text:

```ruby
stream = client.beta.sessions.events.stream_events(session.id)
stream.each do |event|
  case event.type
  in :"session.error"
    puts "[Error: #{event.error&.message || "unknown"}]"
  in :"session.status_idle"
    break unless event.stop_reason.type == :requires_action
  in :"session.status_terminated"
    break
  else
    # not handled
  end
end
```

Only the two status branches end the loop: termination, or an idle state that is not waiting on the client.